# Worked Example: Moving a Project from Claude to Another Agent with XMemo

XMemo, a plugin in the Claude marketplace, is billed in its listing as "the Memory OS for AI agents." The listing says Claude gets a user-owned memory shared with the user's other AI tools, so projects, decisions, preferences, and progress carry over when the user switches AIs. The hypothetical case below shows where three of the plugin's skills would fit.

A developer is redesigning the search feature of a recipe app, first with Claude and later with Codex.

**Step 1: Settle on an approach.** The developer uses the brainstorm skill. As described, it recalls the project's earlier goals, constraints, decisions, and failed approaches. From there it produces distinct options and tests them, ending in a direction that the developer approves.

**Step 2: Record where the work stands.** Partway through the build, the developer uses the checkpoint skill. It saves one verified XMemo working checkpoint for the current project, and this checkpoint replaces the previous one. The aim is that the next session or agent can resume from an exact next action.

**Step 3: Switch agents.** With the work still unfinished, the developer uses handoff-work to prepare a handoff to Codex. This skill covers handoffs between Claude sessions or compatible AI agents, such as Claude, Codex, GitHub Copilot, or Kiro. It works in both directions, so Claude could use the same skill to receive a handoff when the work returns.